**One shared error handler for sends and reads?**

*I'd like a single function that classifies `APIError` for all my Claude Managed Agents (beta) session calls in Python.*

The retryable set is shared, but the rest isn't. Anthropic's reference loop (Python 3.11+, `anthropic` 2.19.0+) retries 408, 409 and 429 everywhere and splits on other 4xx errors. While streaming, retrieving or listing, it raises for all of them:

```python
if 400 <= status < 500 and status not in (408, 409, 429):
    raise
```

On `sessions.events.send` it raises only for 401 and 403, and otherwise logs the error and drops the event:

```python
if status in (401, 403):
    raise
if status < 500 and status not in (408, 409, 429):
    print(f"Send refused, so dropping it: {error}")
    return
```

A retry can't change such an answer, for example when the session was archived.